**Handling `external_storage.failed` and its counterpart**

*I'm writing our organization webhook handler. What triggers this event, and does anything tell me the problem has cleared so I can auto-close the ticket?*

Yes, there is a matching recovery event. Organization webhooks, which were in beta, gained two event types on November 23, 2026. Anthropic runs a daily check on a bucket that you use as customer-owned storage. When the bucket fails that check, you receive `external_storage.failed`. When it passes again, you receive `external_storage.recovered`.

Open the ticket on the first event and close it on the second. Both events follow the result of the daily check, so set your team's expectations for alert and recovery timing around a daily cadence.